`claude-haiku-5-5` is the model ID of Claude Haiku 5.5, the fastest and most cost-effective current Claude model. With effort set to `low`, it handles simple, high-volume requests, and classifying support tickets is one such request. In the Anthropic Python SDK, effort is passed through `output_config`:

```python
message = client.messages.create(
    model="claude-haiku-5-5",
    max_tokens=2048,
    output_config={"effort": "low"},
    messages=[{"role": "user", "content": classification_prompt}],
    stream=False,
)
```

Here `client` is an `anthropic.Anthropic()` instance, and `classification_prompt` holds the ticket text along with the routing instructions.